**The fingerprint command shows a new CA on one install and prints nothing on another. Is its output all I need before removing a Claude Enterprise MCP tunnel install?**

No, the output alone can miss a certificate authority (CA) that is still in service. For an install that is partway through a CA replacement, record two things: the old CA's fingerprint, taken from your own records, and any new fingerprint that the command prints.

Two further cases belong in the record. One is a CA that is still served after a return to the old CA. The other is your second case, a CA still served by an install that prints nothing. The **Add an old CA that is still served** part of the "Revoke an unused certificate" procedure describes both.